Reading every event does not use up an accumulating stream (one created with `accumulate()`) in the Claude API Rust SDK. When the loop exits, the complete message remains available, usage figures included. A service that logs output token counts per request can await `final_message()` at that point and read `usage.output_tokens` from the result.

```rust
// after the try_next() loop
let message = stream.final_message().await?;
println!("{}", message.usage.output_tokens);
```